A tech lead at a newspaper has always given Claude one extra standing instruction in her GitHub workflow: follow the team's coding standards. While upgrading, she finds two similar-looking flags and is unsure which one keeps the behavior she has now.

The one she wants is `--append-system-prompt`. In Claude Code Action v1.0, the `custom_instructions` input is deprecated, and its replacement is that flag placed inside `claude_args`, the input that carries CLI-style options. It appends her text to the default prompt, which is how v0 behaved. The other flag, `--system-prompt`, replaces the default prompt entirely, so choosing it would discard the default instead of adding to it.

Her v0.x line:

```yaml
custom_instructions: "Follow our coding standards"
```

becomes, in v1.0:

```yaml
claude_args: |
  --append-system-prompt "Follow our coding standards"
```